**Q: Our in-app survey in Claude ended on schedule last Friday, but there's no "closed" event in the compliance feed. Did something break?**

Nothing broke. A survey that reaches its end date records no event. `claude_survey_closed` appears in the Compliance API feed (`GET /v1/compliance/activities`) only when an organization admin closes an in-app survey before its end date, which ends the collection of responses.

Two other admin actions mark a survey's life. `claude_survey_created` records an organization admin launching a survey to its chosen audience, opening it immediately or at a scheduled start time. `claude_survey_deleted` records an admin permanently deleting a closed survey together with every response collected for it.